**Q: If Claude's first answer misses the mark, should I take it that the task is a bad fit and give up on it?**

A first answer is not the end of the task in the Description-Discernment loop, the working method taught in Claude Academy's "AI Fluency: Framework Foundations" course. After you describe a task and evaluate the result, the loop has a Refine step with three actions:

1. Give Claude feedback on what worked and what didn't.
2. Clarify or adjust your description as needed.
3. Request iterations until you are satisfied with the result.

The feedback covers both sides, so name the good parts too. For example, tell Claude that the structure of a draft is right but the length is double what you need, then restate the length you want.